**Q: My Claude Code plugin depends on another plugin that its marketplace serves from npm. I set `^2.0`, so users can only ever get a 2.x release of it, right?**

That guarantee doesn't hold for npm. Claude Code resolves constraints against git tags only for git-backed sources. When the dependency's plugin source is `npm`, `archive`, or `command`, your users can end up with a version outside `^2.0`.

The range still has an effect, but later: Claude Code checks it when the plugin loads. If the installed version of the dependency doesn't satisfy the constraint, your plugin, the dependent one, is disabled. For these three source types, the version being compared is the `version` field in the dependency's `plugin.json`.